A manufacturer's analytics team is building a dashboard of the service logins that Claude uses in Slack, and asks to borrow the admin key from the rotation pipeline. They believe a script can't touch logins that admins entered by hand.

It can. Those logins are credentials in a Claude Tag Bundle, which stores secrets for outside services. In the Claude Tag API (beta, Claude Enterprise only), any key carrying the `write:claude_tag` scope can update or delete credentials that people added outside the API, for example in claude.ai. Read-only credentials are the exception. For that reason, few people and systems should hold such a key. The dashboard only reads, and reading requires `read:claude_tag`, so an Enterprise Admin API key with that scope serves the analytics team.